Which attribute path leads to environments, agents and sessions when using Claude Managed Agents from Python? Start by running `pip install anthropic`, add `import anthropic`, and construct a client with `anthropic.Anthropic()`. Environments are then reached at `client.beta.environments`, agents at `client.beta.agents`, and sessions at `client.beta.sessions`. All three paths share one segment, the client's `beta` namespace.